**Q: I assumed an assistant message in the TypeScript Agent SDK was just the API response, but `content` isn't at the top level. Where is it?**

It sits one level down. `SDKAssistantMessage`, the assistant response type with `type: "assistant"`, holds the response in its `message` field. That field is a `BetaMessage` from the Anthropic SDK, with fields like `id`, `content`, `model`, `stop_reason` and `usage`.

The outer object always has `uuid`, `session_id`, `message` and `parent_tool_use_id`, which is `string | null`. Its optional fields are `error`, `aborted`, `agent_id`, `timestamp`, `context_usage`, `usage_report`, `user_message_uuid`, `user_message_uuids`, `resume_reason` and `supersedes`.

```typescript
function show(msg: SDKAssistantMessage) {
  console.log(msg.session_id, msg.message.model, msg.message.content);
}
```